**Getting claims backed up and citations verified**

To find out whether an AI's statements rest on anything real, a person can tell the assistant to locate references for its claims. When references came with the answer, the follow-up is a request to confirm that they really do support the statements made. Both requests work with Claude or another AI assistant, and Anthropic offers them as ways to cut down on hallucinations, which are answers the model has made up.